**A `NotImplementedError` from the Google Cloud client in Ruby**

If a user profiles call through the Anthropic Ruby SDK's Google Cloud client raises `NotImplementedError`, that matches how `user_profiles` behaved before version 2.3.0. From that release, dated 2026-10-23, the client supported user profiles and directed them to the organization endpoint. The client had gained that endpoint, and moved over to the v1 endpoints, on 2026-10-20 with version 1.81.0.